Name (optional) is a field in the Internal help contact section of a Claude Team or Enterprise organization. It takes the name of the person or team that members contact about access, seats, and organization-managed features, up to a limit of 100 characters. A Primary Owner or Owner may leave it empty. When it is filled in, members see the name alongside the contact's email address in Settings > Account.